The Python MCP SDK command `mcp dev`, run against an MCP (Model Context Protocol) server file, starts a development server and gives the developer a local URL. Visiting that URL in a browser opens the MCP Inspector, the SDK's tool for testing and debugging the server. The URL is typically on port 6277.

```bash
mcp dev mcp_server.py
```